**Empty `input_transformations` after a test edit**

`input_transformations` coming back empty in a 200 response makes a prefix check test inconclusive. The test changes `system` in a conversation, sends it to a model such as Claude Sonnet 5.5 with the Claude API beta header `thinking-binding-controls-2026-08-01`, and leaves `prefix_mismatch_behavior` unset, expecting a thinking block to fail because the content before it changed. An empty array says that no block failed. Confirm that the conversation actually holds a thinking block from the model under test, then try again.